A restaurant booking bot on Claude Opus 4.5 lets the model call a reservation tool. When a call arrives, a small parser that the developer wrote long ago pulls out the date, party size and guest name. Nobody has looked at that parser since launch, and the bot is about to move to `claude-opus-5-6`.

The values that the model passes to a tool are its tool input. Code migrating to Claude Opus 5.6 from Claude Opus 4.5 or Claude Opus 4.1 should be checked for how it reads that input, so the parser belongs on this team's review list. Those two models are the only starting points for which the check is listed.

The developer can send sample bookings through the Messages API in a development environment and confirm that every field is read correctly from Claude Opus 5.6 tool calls.